An IT administrator at an architecture firm is rolling Claude out to several departments. He wants different teams to get different tools, a cap on costs, and a way to let Claude look through team chat without posting in anyone's name. On Claude Enterprise plans, admins decide who can use which products and connectors, which are the links between Claude and outside tools. They also set spend limits for the organization at a granular level. Anthropic says that whichever way a tool is connected, Claude works within the user's existing permissions. Admins can narrow things further by limiting what each connector does. Anthropic's own example matches the administrator's wish: Claude might be able to read Slack but not send messages on the user's behalf.